A coding tool fetches review instructions and reference files from a team server and passes whatever arrives straight to the model. Its maintainer, Tomasz, wants to know which checks belong between the download and the model.

The MCP Skills extension (`io.modelcontextprotocol/skills`) spells them out. It serves skills, directories built around a `SKILL.md` file, over MCP. The host application retains each skill's entry, which includes its `frontmatter` and usually a manifest, the list of the skill's files with sizes and digests. For skills with a manifest, the host MUST do three things:

1. Restrict file reads to URIs in the retained manifest.
2. Verify each file's raw byte size and SHA-256 digest before use.
3. Parse the `SKILL.md` frontmatter and compare it field-by-field with the entry's `frontmatter`.

Tomasz adds these checks around each `resources/read` call. SDK and host support is still being implemented.